Daniel built a card layout for the questions that his event-invitation assistant asks, and it looked fine while Claude was offering color schemes. Then Claude asked a simple yes/no question, and his cards showed empty gray boxes where a picture should have been.

His app uses the TypeScript Claude Agent SDK's `AskUserQuestion` tool with `previewFormat: "html"`, which lets an option carry an HTML fragment in `opt.preview`. A preview is not present on every option. In the AskUserQuestion HTML previews demo from anthropics/claude-agent-sdk-demos, Claude includes an HTML preview on options where it helps, such as color palettes and layout choices, and omits it where it wouldn't, such as yes/no questions and plain text picks.

The demo's React client renders both cases: a card with a preview box, or a card with just the label and description. Daniel's component needs the same two paths, chosen by whether the option has a preview.